**Q: I've clicked through every menu in Claude Desktop and can't find the admin area for Claude for Government. Where is it hiding?**

You won't find it in the app. The Claude for Government admin portal runs in the browser. Take your agency's Claude for Government address and add `/gateway` to the end.

After the move from Claude for Government Web, the work is split this way: people use Claude itself (Chat, Cowork, and Code) in the Claude Desktop app, and they use the browser only to sign in, view their account, and administer. Tasks such as creating a Compliance API key or adding skills as a plugin therefore happen at the `/gateway` address. Which view opens there depends on your role.